Reversia's glossary, the set of merchant-defined rules that the Shopify translation platform passes to Claude, accepts three kinds of rule. Merchants can force a specific term translation, for example always rendering "vestiaire" as "wardrobe" in English. They can exclude brand and product names from translation so these stay unchanged in every language. They can also add free-form natural language instructions, such as "Adapt shoe size conventions for the German market."